An international birdwatching society is holding its annual talk online. Some members want on-screen text of what the speaker says, others want to listen in Spanish or French, and a few follow best with a signer. The volunteer coding the society's Windows app asks which parts of the SDK apply.

The Zoom Meeting SDK has three Windows-only controllers for captions and interpretation, named in the Zoom plugin's singleton hierarchy guide. On-screen text comes from `IClosedCaptionController`, which covers closed captions and live transcription and is fetched with `GetMeetingClosedCaptionController()`. Listening in another language uses `IMeetingInterpretationController`, fetched with `GetMeetingInterpretationController()`, which manages language interpretation channels. The signer is supported by `IMeetingSignInterpretationController`, fetched with `GetMeetingSignInterpretationController()`, for sign language interpretation.

```cpp
IClosedCaptionController* captionCtrl = meetingService->GetMeetingClosedCaptionController();
```

The caption getter includes "Meeting" even though the interface name does not.